The Common Room plugin's Contact Signals guide covers promotions and title changes in its table of job/professional signals. It reads a promotion at the same company as growing influence, which makes the relationship more valuable. For a title change to a decision-maker role, its instruction is "Upgrade the relationship strategy". The guide belongs to the contact-research skill of this partner-built plugin in Anthropic's knowledge-work-plugins repository.